A car-wash chain collects free-text customer reviews, and its developer wants each one reduced to a branch name, a sentiment and a complaint flag. His current prompt begs Claude to "reply only in this format", and a pile of regular expressions cleans up whatever arrives.

Structured outputs on Claude Platform replace that arrangement. The developer writes a JSON schema, which is a description of the fields and their types, and sends it with the request. Claude's response then follows that schema. The feature's status is stable. With a supported model such as `claude-opus-5-6`, he adds this to the Messages API request body:

```json
"output_config": {
  "format": {
    "type": "json_schema",
    "schema": {
      "type": "object",
      "properties": {
        "branch": {"type": "string"},
        "sentiment": {"type": "string"},
        "is_complaint": {"type": "boolean"}
      },
      "required": ["branch", "sentiment", "is_complaint"],
      "additionalProperties": false
    }
  }
}
```